A claim that code is reachable needs a fixed reference point, and earlier pipeline results need checking against that same point before they are reused. In Anthropic's Claude Security plugin this reference is called the pin, and it arrives in Claude's starting instructions. Recording it, and checking it against the pin of any stage-1 handoff ahead of touching the rest of that handoff, is required by the first step of the Early Reachability Audit, stage 2 of the attack-surface-analysis pipeline.